**Code review: a shell profile that hides claude.ai connectors from Claude Code**

The proposed change adds this line to a shared onboarding shell profile:

```bash
export ANTHROPIC_API_KEY="your-key"
```

The same pull request tells new developers to run `/login` in Claude Code and open `/mcp` to find the team's connectors, meaning the MCP (Model Context Protocol) servers added in claude.ai.

**Reviewer comment 1.** These two parts conflict. Connectors reach Claude Code automatically and appear in `/mcp` marked as coming from claude.ai, but only while a claude.ai subscription login is the active authentication method. When `ANTHROPIC_API_KEY` is active, Claude Code doesn't load them, and having run `/login` before makes no difference.

**Reviewer comment 2.** Substituting another credential source won't solve it. Connectors also stay unloaded when `ANTHROPIC_AUTH_TOKEN` or `apiKeyHelper` is active, or when `CLAUDE_CODE_OAUTH_TOKEN` holds a token from `claude setup-token`. The same is true when `ANTHROPIC_PROFILE`, the federation variables, or an active Anthropic profile provides the credential, and when a third-party provider such as Amazon Bedrock or Google Cloud's Agent Platform is active.

**Requested change.** Remove the export for developers who need connectors, and give anyone already affected this recovery sequence:

1. Run `/status` in Claude Code to identify the active authentication method.
2. Take away whatever is overriding the login. For this profile, that means unsetting the variable:

   ```bash
   unset ANTHROPIC_API_KEY
   ```

   In the other cases, unset the relevant variable, remove the `apiKeyHelper` setting, or switch off the profile.
3. Run `/login` and choose the claude.ai account.